Checking a stored MCP OAuth credential and archiving it afterwards takes two IAM permissions on Claude Models on Google Cloud (Anthropic managed). The check, `POST /v1/vaults/{vault_id}/credentials/{credential_id}/mcp_oauth_validate`, needs `vaults.verify`. The archive call, `POST /v1/vaults/{vault_id}/credentials/{credential_id}/archive`, needs `vaults.archive`, the same permission that covers archiving the entire vault with `POST /v1/vaults/{vault_id}/archive`. A caller with `roles/claude.viewer` can do none of this, because only `roles/claude.user` and `roles/claude.admin` carry the two permissions.